**I added `managedMcpServers` to my `~/.claude/settings.json` and Claude Code gave me a warning. I thought MCP keys worked in any settings file?**

Several do, but this one is limited to managed settings, meaning the settings an organization deploys. `managedMcpServers` provides remote MCP servers to every user and requires Claude Code v2.1.259 or later. When Claude Code finds it in user settings (`~/.claude/settings.json`), project settings (`.claude/settings.json`) or local settings (`.claude/settings.local.json`), it warns you and ignores the key.

Putting the key in managed settings still leaves two places uncovered. Claude Code doesn't read it in the Claude Desktop app's Code tab when that runs on a third-party deployment, and it doesn't read it in the app's Cowork sessions.